The `cma-server` binary that handles `sched` commands for dynamic workflows (beta) in self-hosted Claude Managed Agents has a different path per deployment. Kubernetes uses `/usr/local/bin/cma-server`:

```bash
kubectl -n cma-server exec deployment/cma-server -- /usr/local/bin/cma-server sched -config /etc/cma-server/config.yaml runs
```

Substitute the earlier object names if the server values file sets `earlierNames: true`. Docker Compose uses `/opt/cma-server/bin/linux_amd64/cma-server` on `x86_64` and `/opt/cma-server/bin/linux_arm64/cma-server` on `aarch64`, reached through `docker compose exec cma-server sh -ec` from the directory holding `docker-compose.yml`.